**The iOS Video SDK skill in the Zoom plugin**

Anthropic's knowledge-work-plugins repository on GitHub contains a partner-built Claude plugin for Zoom, which helps with planning, building and debugging Zoom integrations. One of its parts is a platform skill for the Zoom Video SDK on iOS. The skill is intended for developers who build custom video experiences for iOS, and it applies whether the interface is written in UIKit or in SwiftUI.

The skill's scope has two further parts. The first is session state, which the app manages through a tokenized join and through event callbacks. A tokenized join means that the app enters a session by presenting a token, and event callbacks are how the SDK reports events back to the app. The second part is the set of media and communication features that the app supports: camera, mic, share and chat, plus optional advanced media flows.

Three prerequisites come before any of this work. The developer needs an iOS project into which the Video SDK binary has been integrated. A backend service has to exist for generating tokens. The app also needs permissions handling for the camera and the mic. These prerequisites line up with the scope: the backend service supplies the token that a tokenized join depends on, and the permissions handling covers the two devices that camera and mic support rely on.

For further detail the skill points to Zoom's documentation at https://developers.zoom.us/docs/video-sdk/ios/ and to the API reference at https://marketplacefront.zoom.us/sdk/custom/ios/annotated.html.